Turning off the Security posture page for an organization is one reason its results can vanish from your daily comparison of stored attestation activities with current results. Other candidates are a deleted organization and the end of your access, of Security posture, or of the endpoint for that organization. Any of these can lie behind one symptom in the Compliance API: the Security posture endpoint, which used to give a 200 for the organization, now gives a 404 on several runs in a row.